**Q: I use the Claude extension in Chrome all day. How do I switch its side panel over to Cowork? I can't find a toggle.**

You don't need to switch anything. Opening the Claude in Chrome side panel starts a Claude Cowork session directly, so you can describe your multi-step task as soon as the panel is open.

Cowork in the Chrome side panel is available on all paid plans, meaning Pro, Max, Ultra, Team and Enterprise. Enterprise plans have one extra condition: an owner needs to enable two things, Claude in Chrome and Cowork in the cloud. If you are on Enterprise and the side panel isn't giving you a Cowork session, check with an owner that both have been turned on.